Last month a laundromat-chain support bot went down because a colleague disabled the company-held key that Claude relies on, and the developer first learned of it from a store manager. He wants Anthropic to tell him directly next time.

Organization webhooks on the Claude API (beta, header `webhooks-2026-10-07`) do this for a customer-managed encryption key (CMEK), which the Admin API calls an external key. He registers an endpoint under `/v1/organizations/webhooks` and puts two types in `enabled_events`:

* `external_key.failed`: his key management service (KMS) keeps refusing Anthropic's use of the key.
* `external_key.recovered`: after that failure event, the key works again when Anthropic uses it.

Either event might not arrive, so two backstops belong beside them. He alerts on the Messages API errors `cmek_key_disabled`, `cmek_key_network_blocked` and `cmek_key_unreachable`, and he catches up on missed events at a regular interval.